**Q: Does MCP itself reject weak or unchecked state handles? I figured the 128-bit entropy rule was enforced by the protocol.**

It is not enforced. The handle security recommendations in SEP-2567 (created 2026-03-11) are guidance, not a protocol requirement. That covers validating `(handle, auth_context)` on every call for authenticated servers, and using at least 128 bits of cryptographically secure entropy, unpredictable inputs and a bounded lifetime for unauthenticated ones.

The reason is that the Model Context Protocol has no handle concept to enforce them against. Explicit state handles are a tool-design pattern with no schema or wire format, so a `basket_id` is an ordinary string on the wire. Applying these protections is up to the server author.